Where a conversation is cut for summarizing matters on the Claude API. No gap may fall between the summarized part and the turns that are retained. The retained part also can't open with a `role: "system"` message or with the same role that ended the summarized part, since the API would merge either into the preceding message. These constraints explain why an on-demand compaction request (beta `compact-2026-09-04`) repeats an earlier request's `messages` exactly.